Before an application sends a request that relies on Claude calling tools from its own code, it can confirm that the chosen model handles this. The feature in question is programmatic tool calling on the Claude API, which uses code execution tool version `code_execution_20260120` or later. Look the model up in the Models API and read its `capabilities.code_execution.supported` value.